`/account-research`, a skill in the Sales plugin for Claude Cowork, is a starting point that you can customize with your own practices. You can also save the work done in a task as a new skill. One prompt covers either route:

```
Make what we've done in this task so far into a skill, or edit the /account-research skill with my feedback.
```

Once customized, the skill carries your ICP (ideal customer profile), section order and opener style. Sharing it with teammates means every rep researches accounts the same way and managers see a consistent brief.